**`workspace:manage_tunnels` and the OIDC issuer**

`workspace:manage_tunnels` is the scope a federation rule must have before an MCP tunnel on Claude Platform (research preview) can use programmatic access, the mode in which your tunnel stack provisions credentials through Workload Identity Federation. During tunnel creation, the **Federation rule** picker lets you select such a rule or click **Create federation rule** to make one inline. A registered OIDC issuer is required too, such as a Kubernetes cluster, AWS IAM, Google Cloud or GitHub Actions. Register it on the **Issuers** tab of the Claude Console's **Workload identity** page.